**Google Workspace connector data and model training**

Gmail, Google Drive, and Google Calendar connector data in Claude is not used to train Anthropic's models. One exception applies on consumer products such as Claude Free, Pro, Max, and Ultra, and Claude Code used with those accounts. If a user there has chosen to allow chats and coding sessions to be used for model training, two kinds of content may be used to improve the models: material the user copies and pastes from Gmail, Drive, or Calendar, and Claude's responses that include specific information from these connectors.